**Who removes an expired reminder: the API or your code?**

The Claude API stops showing the reminder to Claude, and your code removes nothing. Clearing happens at the following user message, and a message with nothing but `tool_result` blocks is enough to trigger it. Your `messages` array should go on including the reminder word for word, in its spot after the user message with the tool results, unless it contains text you must delete. Dropping or editing it breaks the thinking produced afterward on models with preserved thinking. This is how `clear_at: "next_user_message"` behaves on a system message, under the beta header `mid-conversation-system-clear-at-2026-08-21`.